An appointment scheduling product runs a provisioning job that connects each customer's own bucket to that customer's existing Claude Platform workspace. For one customer, the request comes back with `baa_confirmation_required`, and the developer's generic handler queues it to run again.

The job is turning on Enterprise Frontier Safeguards (EFS) in a linked workspace, meaning a workspace tied to one customer's user profile. Its Admin API request attaches the bucket and turns off Anthropic Human Review. When that request returns `baa_confirmation_required`, the next step is to create a new linked workspace in the Claude Console instead of continuing with the existing one.

Since the step happens in the Claude Console, the developer changes the handler for this response. It now stops processing that customer and opens a ticket telling a teammate to create the new linked workspace there.